**`csp.resourceDomains` on an MCP App resource**

`resourceDomains`, inside the `csp` setting of an MCP App's UI resource, tells the host's sandbox which origins to allow scripts from. It matters because the sandboxed frame, by default, runs only scripts that are inline or from its own origin. Importing the MCP Apps SDK's `App` client from `unpkg.com` therefore needs this entry in the resource contents:

```js
_meta: { ui: { csp: { resourceDomains: ['https://unpkg.com'] } } },
```

For production, serve the client script from your own origin or bundle it into the HTML, and list only that origin.